**Fetching or changing a Zoom Room's settings**

An integration that retrieves a Zoom Room's settings calls Get Zoom Room settings, whose granular OAuth scope is `zoom_rooms:read:room_settings:admin` or `zoom_rooms:read:room_settings:master`. Changing those settings goes through Update Zoom Room settings, which swaps the action to `update`:

```text
zoom_rooms:update:room_settings:admin
zoom_rooms:update:room_settings:master
```

The endpoint-to-scope pairings are recorded in `granular-scopes.md`, part of the OAuth skill of the partner-built Zoom plugin for Claude, which lives in Anthropic's knowledge-work-plugins GitHub repository.